Someone holding a CSV, Excel, Parquet or JSON file may want to view its columns, get an answer out of it, join it with a second file, or receive the output in a different file type. Doing this in SQL, starting from adding the file, is the job that the Claude marketplace listing gives to supersql-data-files, a skill of the Supersql plugin.